Assembly instructions for a flat-pack furniture brand come from two services, one on the Messages API and one on Claude Managed Agents. An engineer tries to write a single helper that switches on "ask the smarter model" and collects its replies for both. It works for one service only.

The advisor, a beta feature that lets a working model consult a stronger one mid-task, differs between the two APIs at both ends:

| | Messages API | Managed Agents |
| --- | --- | --- |
| Setup | Tool definition of type `advisor_20260301` in `tools` | `advisor` setting in the agent's `multiagent` block |
| Output | `advisor_tool_result` blocks in the response | Thread events on the session's event stream |

The helper therefore needs two branches. One adds the tool to each request and parses the response blocks. The other sets `"advisor": {"type": "enabled", "model": ...}` on the agent and listens to the event stream.